**Q: A customer churned, and their user profile is already marked for EFS. Can I recycle it for a new account? And how often can I change a profile?**

Don't recycle it. When you mark a user profile as eligible for Enterprise Frontier Safeguards (EFS), that mark covers only the customer you made it for. The new account needs its own eligibility check and its own user profile.

As for changes, a customer's user profile on Claude Platform is meant to stay the same. If you do need to change it, the limit is no more than one change in any 30-day period.